**Three teams own SPIRE Server, the discovery service and our Claude Console setup. What single value do they have to agree on?**

They agree on the public URL of the SPIRE OIDC Discovery Provider, the helper that serves the discovery document and signing keys (JWKS). The SPIRE Server team sets it as `jwt_issuer`, which becomes the `iss` claim in every JWT-SVID (SPIRE's signed workload token). The discovery team lists the same hostname under `domains`. Whoever configures Workload Identity Federation registers that URL with Anthropic as the federation issuer.

```text
# server.conf, inside server { }
jwt_issuer = "https://oidc-discovery.prod.example.com"

# oidc-discovery-provider.conf
domains = ["oidc-discovery.prod.example.com"]
```

The first setting holds the full URL, and the second holds only the hostname.